An IT generalist at a chain of bike shops keeps a simple inventory of the company's software, with a column for the address each tool talks to. The finance team has just added a plugin to Claude, and he needs to fill in that column.

The answer is in the "What's included" part of the marketplace listing for Windsor.ai for Finance. The plugin includes a connector called Windsor Finance, and that connector connects to `mcp.windsor.ai`. His inventory row therefore holds three names that are easy to mix up: the plugin is Windsor.ai for Finance, the connector inside it is Windsor Finance, and the address is `mcp.windsor.ai`.

The connector ships alongside the plugin's skills, slash commands and finance analyst, which report on Stripe, QuickBooks, PayPal, Xero, Chargebee and Braintree through Windsor.ai.